Signing in to Claude Code through an organization's identity provider, with no `apiKeyHelper` script, became an option during the week of December 14–18, 2026. Anthropic's changelog ties it to one condition: the organization runs Claude Code through an LLM gateway of its own. In that case admins use device management to configure what the changelog calls company sign-in.